A technical lead oversees three AI connectors: a new one in TypeScript, an older TypeScript one, and one in Python. She wants to know which reference documents Claude should load for each.

The mcp-builder skill in Anthropic's anthropics/skills repository lists the addresses for the MCP (Model Context Protocol) SDKs. For TypeScript SDK v2, it points to the README, loaded with WebFetch, and to the full docs index:

```
https://raw.githubusercontent.com/modelcontextprotocol/typescript-sdk/main/README.md
https://ts.sdk.modelcontextprotocol.io/v2/llms.txt
```

For v1 projects only, it points to the README on the `v1.x` branch:

```
https://raw.githubusercontent.com/modelcontextprotocol/typescript-sdk/v1.x/README.md
```

For the Python SDK, it says to use WebFetch to load:

```
https://raw.githubusercontent.com/modelcontextprotocol/python-sdk/main/README.md
```

If her older TypeScript project depends on `@modelcontextprotocol/sdk`, it is a v1 project and the `v1.x` README applies to it.